**Q: I run a small shop and want to know who I'm really up against in advertising. My understanding is that AdWhispr Ads for Claude can pull a rival's public ads and also work out who the rivals are. Is that right?**

Yes, on both counts. For research, the AdWhispr Ads plugin for Claude ingests a brand's entire public ad library from Meta and TikTok, and it does so for any brand. Its marketplace listing also says it finds verified competitors, described as brands actually running ads in your niche right now. The material it ingests is the brand's public ad library, and the two platforms named for that ingestion are Meta and TikTok.